To follow the progress of a deletion, a developer at a recipe-sharing app polls the Slack channel's ID right after clearing it from Claude. Each poll comes back as not found, and the developer concludes that every piece of data must already be gone.

The status code is expected, but the conclusion goes too far. Once a channel is removed with the Claude Tag API (beta, Claude Enterprise organizations only), requests with that channel's `slch_` ID return `404` from then on. Deletion happens in two stages: the channel's settings and Bundle attachments are gone at once, and the rest of what is being removed, such as sessions and memory, is deleted in the background.

The app should drop the polling loop, stop sending requests with the old ID, and treat a `404` for it as the normal result of removal.